Devon, an operations analyst, is asked to audit the fields his company tracks in Zoom and then retire the unused ones. He wants to know whether viewing and changing them take different permissions.

They do. Zoom's classic OAuth scopes, the named permissions granted to an app, have three entries in the TrackingField category, recorded in `classic-scopes.md` in the Zoom plugin of Anthropic's knowledge-work-plugins repository. `tracking_fields:read:admin` covers "List tracking fields" and "Get a tracking field". `tracking_fields:write:admin` covers "Create a tracking field", "Update a tracking field" and "Delete a tracking field". `tracking_fields:master` covers all five APIs and is described as "View and manage sub account user tracking fields".

Devon's audit calls are listed under the read scope and his cleanup call under the write scope. The master scope concerns sub accounts.